**Q: Isn't `--allow-dangerously-skip-permissions` just a longer spelling of `--dangerously-skip-permissions` for `claude agents`?**

No, the two flags do different things. `--dangerously-skip-permissions` starts dispatched sessions in `bypassPermissions` mode, where a session can act without approval. The `--allow-` version only makes that mode selectable:

```bash
claude agents --allow-dangerously-skip-permissions
```

Opening Claude Code's agent view (a research preview) this way shows the bypass disclaimer. Accepting it adds `bypassPermissions` to the `Shift+Tab` cycle of permission modes in each session you dispatch from the view, but the sessions don't start in that mode. It fits the case where you want to switch a particular background session into bypass later instead of running all of them that way from launch. The flag matches the top-level CLI flag of the same name.